**Q: I'm drafting the write-up for our Claude cost search before we run it. Is there one caveat that has to appear in it?**

State the load-bearing assumption: at fixed effort, quality rises with model tier. A model × effort staircase walk, which skips grid cells instead of testing them all, depends on that regularity to decide what to skip.

It held in every measured pair, but that is evidence and not a guarantee for your app. If the ordering bends on your workload, the walk mis-prunes and discards the wrong cells. The registered confirm, the check you commit to in the plan, exists partly to catch that failure, so name both the assumption and the confirm.